**Denying or asking before web searches in Claude Code**

To have a deny rule or an ask rule apply to Claude Code's web searches, write the tool name with nothing after it. Adding words in parentheses produces a rule that permission checks don't match. Since January 5, 2027, when version 2.1.359 shipped, Claude Code has flagged that form, `WebSearch(some words)`, with a warning at startup. The rule that applies to every search is `WebSearch`.